File uploads in the Anthropic Ruby SDK lose their automatic retries for one kind of input. Repeating an upload would require rewinding to the start of the data, which a pipe doesn't permit, and the library has no way to tell a pipe from a file when all it holds is a descriptor. For that reason, handing `anthropic.files.upload` a raw `IO` descriptor is allowed but turns retries off.